A developer of a photo-printing service relies on several open-source libraries, and she is tired of automated scans raising issues her team ruled out long ago. Anthropic's May 27, 2026 guide "Using LLMs to secure source code" lists three practices for the threat model, the record of what counts as a vulnerability:

- **Consider dependencies' security policies.** Many open-source projects publish one, such as vLLM's `security.md`, SQLite's "Defense Against the Dark Arts" and ImageMagick's security policy. The threat model should consider them directly instead of rebuilding a policy from scratch.
- **Name what is trusted.** If config files or authenticated clients are trusted, document it. These assumptions help separate non-exploitable bugs from actual exploits.
- **Include a `THREAT_MODEL.md` with the code.** Keep it in the repo and update it as code changes. The discovery agent, which searches for vulnerabilities, can read it first and skip known non-issues.